After a Function member discusses lab results with Claude through the Function Health connector, the sensitive health data is meant to stay out of later conversations. The member's areas of concern are different: Claude continues to keep them in mind so that they can inform conversations. Anthropic designed Claude's memory feature to draw this distinction.